A recruiter for a hospital's support staff worries that candidates will drop out if their first conversation is with software instead of a person. Fountain, a frontline workforce management platform powered by Claude, reports a preference in the other direction. In Anthropic's case study, Will Jensen, Fountain's Senior Director of Strategic Projects, said: "Our reports show that frontline applicants and workers prefer our AI tooling as well, with the majority of applicants opting to speak with our AI Recruiter instead of a human." The claim rests on Fountain's own reports. The study adds a practical point about access: the AI interface works at any hour with no time constraints, so applicants can complete the screening process at their own convenience.